**Q: With a name like Investment Highlights, I take it the last tab of a datapack-builder workbook lists only the positives?**

No, risks belong there as well. In the datapack-builder skill from Anthropic's Investment Banking plugin, Tab 8 (Investment Highlights) is a narrative summary of the key investment thesis points, and risk factors with their mitigation strategies are among its contents. The rest of the tab consists of a detailed writeup of competitive strengths, growth opportunities and strategic initiatives, an assessment of management and its track record, and a summary of the investment thesis. For presentation, the skill tells Claude to use clear headers, bullet points and concise paragraphs.